**Work items identify a session but omit its metadata**

A claimed work item, the unit that a poller takes from a self-hosted environment's work queue in Claude Managed Agents (beta), includes the ID of the session to run. The session's `metadata` is not part of it. A spawn script or `--on-work` handler that needs the metadata, for instance to learn which files to stage, uses that ID to fetch the session:

```
GET /v1/sessions/{session_id}
```

It then reads `metadata` from the retrieved session.